**Q: Our Zoom bot has to save its own audio and video files. That means raw recording rather than Zoom's cloud recording, yes?**

A: Yes. The Meeting SDK Bot (Linux) guide in the partner-built Zoom plugin for Claude, found in anthropics/knowledge-work-plugins, says to use raw recording when the bot must process or persist media itself, and a bot that writes its own audio and video files is the goal it pairs with this mode. The path is `StartRawRecording()` plus the raw audio and video delegates, the interfaces through which the bot receives the media. The skill for it is `zoom-meeting-sdk` (Linux). The guide assigns the cloud-recording path to a different need: retrieving Zoom-managed recording assets after the meeting.